**Q: When Step 4 of the clinical-trial-protocol skill writes `waypoints/04_protocol_operations.md`, is that the whole finished protocol?**

No, that file holds Sections 8-11 only. In Anthropic's anthropics/healthcare repository, Step 4 of the skill has Claude generate Section 8, then Section 9 using the sample size calculation results, then Sections 10 and 11. Claude writes all four to the new file `waypoints/04_protocol_operations.md` and confirms that the file was created successfully. The earlier sections live in their own waypoint files, `waypoints/02_protocol_foundation.md` and `waypoints/03_protocol_intervention.md`. According to the note attached to this procedure, the final concatenation of all sections is performed in Step 5.